The cold-start-interview skill of the employment-legal plugin, in Anthropic's claude-for-legal repository, tells Claude to record setup answers in three sections of the plugin's config CLAUDE.md file:

```
## Who's using this
## Available integrations
## Outputs
```

They go immediately after the file's first section and follow the template in `${CLAUDE_PLUGIN_ROOT}/CLAUDE.md`. Every skill in the plugin depends on them: they drive which work-product header is chosen for outputs and how features fall back when an integration is missing.